**Triage help: which Python SDK v2 message errors are only the type checker talking?** I have a pile of new warnings and want to rank them.

Two common ones in the Anthropic Python SDK v2 affect type checking only. First, `{"role": role, "content": text}` matches no member of the `MessageParam` union when `role` can hold several roles. Build one role at a time:

```python
if role == "user":
    return {"role": "user", "content": text}
return {"role": "assistant", "content": text}
```

Second, pyright reports `message["content"]` on a `BetaMessageParam`, because `content` is optional in `BetaSystemMessageParam`. Use `message.get("content")`, or first check that `message["role"]` is not `"system"`. Rank calls to or subclasses of `MessageParam` and `BetaMessageParam` higher, since those raise a `TypeError` at runtime.